**Checking skills that live in a plugin folder**

When a custom skill for Claude sits inside a plugin folder, you can check all of the plugin's skills in a single run. The check tries to parse each skill's YAML frontmatter and reports a `SKILL.md` file where parsing fails. Seeing `✔ Validation passed` means the plugin passed. For a plugin folder named `my-plugin`, the command to type in your terminal is:

```bash
claude plugin validate ./my-plugin
```